For spatial interactions between cell types, the Bio-Research plugin's scvi-tools skill (anthropics/knowledge-work-plugins) starts from DestVI's per-spot proportions, held in the columns listed in `prop_cols`. It builds a spatial neighbor graph, labels each spot with its highest-proportion cell type in `obs['dominant_type']`, and passes that column as `cluster_key`. The analysis applied to those labels is squidpy co-occurrence: `sq.gr.co_occurrence` computes it and `sq.pl.co_occurrence` draws it.

```python
import squidpy as sq

sq.gr.spatial_neighbors(adata_spatial)
adata_spatial.obs['dominant_type'] = adata_spatial.obs[prop_cols].idxmax(axis=1)
adata_spatial.obs['dominant_type'] = adata_spatial.obs['dominant_type'].str.replace('prop_', '')
sq.gr.co_occurrence(adata_spatial, cluster_key='dominant_type')
sq.pl.co_occurrence(adata_spatial, cluster_key='dominant_type')
```